**When Claude proposes work instead of launching it**

At times Claude offers a set of possible threads in a project and leaves the starting to you. You can launch a single proposal with its arrow, or, if several proposals appear, launch every one with the button below them. These proposals appear in a list labeled **Suggested threads**. It belongs to Projects in Claude Code, the public beta feature (Pro, Max, Ultra, Team, and Enterprise plans) where Claude coordinates tasks as parallel sessions called threads.